CircleCI, the company that built the autonomous agent Chunk, achieved 90%+ prompt cache efficiency in production with Claude, according to the CircleCI case study. The case study explains what the figure means in practice: context was reused across workflows rather than being reprocessed.